A developer building an event-driven Zoom integration with Claude may need to implement subscriptions, verify signatures, handle deliveries, deal with retries or choose which event types to use. Once the work has been routed to an event-driven workflow, the partner-built Zoom plugin supplies a reference skill for those tasks. The plugin lives in the anthropics/knowledge-work-plugins repository that Anthropic publishes on GitHub, and the skill is named `setup-zoom-webhooks`, with the slash form `/setup-zoom-webhooks`.